**Worked example: a one-time setup program for Claude Managed Agents (Go SDK)**

Suppose a team has to provision its Managed Agents resources from code. The program below runs once, during setup, and prints two IDs. It needs the SDK, installed with `go get github.com/anthropics/anthropic-sdk-go/v2`.

```go
import (
    "context"
    "fmt"

    "github.com/anthropics/anthropic-sdk-go/v2"
)

func main() {
    client := anthropic.NewClient()
    ctx := context.Background()

    environment, err := client.Beta.Environments.New(ctx, anthropic.BetaEnvironmentNewParams{
        Name: "my-dev-env",
        Config: anthropic.BetaEnvironmentNewParamsConfigUnion{
            OfCloud: &anthropic.BetaCloudConfigParams{
                Networking: anthropic.BetaCloudConfigParamsNetworkingUnion{
                    OfLimited: &anthropic.BetaLimitedNetworkParams{
                        AllowPackageManagers: anthropic.Bool(true),
                        AllowMCPServers:      anthropic.Bool(true),
                    },
                },
            },
        },
    })
    if err != nil {
        panic(err)
    }

    agent, err := client.Beta.Agents.New(ctx, anthropic.BetaAgentNewParams{
        Name: "Coding Assistant",
        Model: anthropic.BetaManagedAgentsModelConfigParams{
            ID: "claude-opus-5-6",
        },
        System: anthropic.String("You are a helpful coding assistant."),
        // Tools left out of this sketch
    })
    if err != nil {
        panic(err)
    }

    fmt.Println(environment.ID, agent.ID)
}
```

The first call creates a cloud environment named `my-dev-env`. It returns two values, the environment and an error, and the printed environment ID begins with `env_`. Filling `OfCloud` selects the cloud configuration. Inside it, `OfLimited` selects limited networking, with `AllowPackageManagers` and `AllowMCPServers` both set to true through `anthropic.Bool`.

The second call creates the agent, here configured with `claude-opus-5-6`. Agents in Managed Agents persist after they are created, so the team saves `agent.ID` and supplies that same value to every later `client.Beta.Sessions.New` call. The serving application never repeats the create call while it handles a request: in production, agent creation stays in a setup step like this one. Only the `anthropic` package is imported here, because the default client needs no options. A program that did pass client options would also import `github.com/anthropics/anthropic-sdk-go/v2/option`.